**Q: Our Claude usage dashboards show plenty of activity, but I can't tell what people are actually doing with it. Is there a built-in way to just ask them?**

Yes. Surveys, a beta feature for Claude Enterprise plans, let admins put short questions in front of users inside the product and read the aggregated answers in the Admin console. You'll find them in the Analytics section. The two tools answer different questions: usage analytics measure how much your team relies on Claude, and surveys capture what work people bring to it and which obstacles they run into. One limit applies during the beta: organizations that use customer-managed encryption keys (CMEK) can't run surveys.